**Q: I'm writing my first Claude skill and want to check my understanding. The full instructions go in the main body of SKILL.md, and that part only gets pulled in when the skill looks relevant. Correct?**

Yes, that matches Anthropic's "Complete Guide to Building Skills for Claude". Skills load in three levels, a scheme the guide calls progressive disclosure, and the `SKILL.md` body is the second level. It contains the full instructions and guidance, and it is loaded when Claude thinks the skill is relevant to the current task. That sets it apart from the first level, the YAML frontmatter, which is always present in Claude's system prompt, and from the third level, the linked files, which Claude opens only as needed.